**Dependencies and credentials in Anthropic's Managed Agents tutorials**

Package installation happens inside the notebook itself, and a notebook that requires a credential asks for it with a prompt. This holds for each notebook in Anthropic's tutorials on its hosted agent runtime, where an agent and a sandboxed environment are defined once and then run in sessions that persist files, tool state and conversation. Those tutorials are the Claude Managed Agents cookbooks, kept under `managed_agents` in the GitHub repository anthropics/claude-cookbooks.